**Code review: batch tool handler for Claude on Amazon Bedrock (Python)**

This change adds `batch_tool`, a tool through which Claude invokes several other tools in one call, modeled on the Claude Academy course "Claude with Amazon Bedrock". Two lines need fixing before it merges.

**Comment 1: the dispatcher branch.** The main dispatcher, `run_tool`, does need a case for the new tool, but the submitted version unpacks the input the way the other tools' branches do:

```python
# incorrect
elif tool_name == "batch_tool":
    return run_batch(**tool_input)
```

The batch tool is the exception to that convention. Its handler has to work with the raw input structure, so `tool_input` goes in directly, with no splat operator (`**`):

```python
elif tool_name == "batch_tool":
    return run_batch(tool_input)
```

**Comment 2: the arguments.** The submitted loop contains this line:

```python
# incorrect
args = invocation["arguments"]
```

In the `batch_tool` schema, `arguments` has the type `string` and holds the target tool's arguments encoded as JSON. It is not an object, so this line would pass unparsed text to the target tool. Decode it first with `json.loads(invocation["arguments"])`.

**Handler after the fix:**

```python
def run_batch(tool_input):
    batch_output = []
    for invocation in tool_input["invocations"]:
        tool_name = invocation["name"]
        args = json.loads(invocation["arguments"])

        tool_output = run_tool(tool_name, args)
        batch_output.append({"tool_name": tool_name, "output": tool_output})

    return batch_output
```

The remaining structure is right as submitted. The function walks through `tool_input["invocations"]`, reads each tool name, reuses the existing `run_tool` to run it, and returns the collected results as one list.